`evals/` is the folder in which Anthropic's launch-your-agent skill keeps the golden set of test cases for a Claude Managed Agent. Each case has its own folder containing `input.*` and either `expected.md` or a known-good artifact. The `run-evals.sh` script loops over the cases: it creates a session per case, kicks it off, and collects the `outcome_evaluations[]` verdicts and usage into `evals/results-<agent-version>.json`.